When an attempt to bring back a past session in Claude Code agent view ends with the hint `isn't available in agent view`, check what you typed and how the view was launched. Extra text, whether a session id or a search term, triggers the failure, and removing it is the fix. Launch flags trigger it too: `--cwd`, `--safe-mode`, and flags like `--permission-mode` or `--settings`. In that situation, run `claude agents` again from the shell with the flag dropped. The form that works in this research-preview screen is a bare `/resume`.